# Troubleshooting: Feature Works Locally but Fails Silently After Deployment

**Context:** a chatbot application from the Claude with Amazon Bedrock course, deployed to AWS Amplify and monitored by an automated debugging workflow, a GitHub Action that hands production errors to Claude.

## Symptom

Local testing passes: the chatbot answers questions and produces spreadsheets with fake data. After deployment to AWS Amplify, the same tests give a different result. The spreadsheet request goes through, yet no data appears. This is a production-only error, meaning the application works in development and breaks in the live environment.

## Error message

The CloudWatch logs contain this line among extensive output:

```
The provided model identifier is invalid
```

## Cause

Claude found that production was using an invalid model identifier. The model ID contained a typo, and that ID was referenced only in the production configuration.

## Resolution by hand

Without automation, the usual path has four parts: hunt through CloudWatch logs for the error, parse the error details and stack traces, debug why the code acts differently in production, and finally fix the issue and redeploy. A cryptic message hidden in long logs can make this path time-consuming.

## Resolution through the automated workflow

Claude identified the problem, found the correct model ID format, and updated the configuration file. The fix was committed with a clear explanation of what went wrong and how it was resolved. The resulting pull request was organized under the headings "Error", "Root Cause" and "Fix Implemented", and it gave the corrected model ID in `lib/ai/providers.ts`.